**What the Multi Round-Trip Requests pattern provides**

Multi Round-Trip Requests (MRTR), part of the Model Context Protocol (MCP) 2026-07-28 specification, gives servers one standardized way to request additional information during the processing of a client request. It covers server-to-client requests such as `roots/list`, `sampling/createMessage` and `elicitation/create`. Two pieces of infrastructure are not required for it to work: a storage layer shared across server instances, and stateful load balancing.